**The "Not specified" instruction in the Claude Cookbook sublease prompt**

"Not specified" is the label that the Claude Cookbook's guided sublease summary prompt tells Claude to use for missing information. The Python function `guided_sublease_summary` sends this line as part of its prompt:

```text
If any information is not explicitly stated in the document, note it as "Not specified".
```

The guide's example call, `guided_sublease_summary(text)`, leaves the model at its default of `claude-sonnet-5-5`. In the printed summary of the sublease between Cohen Brothers and Taberna Capital Management, the term and rent block contains the line `Security Deposit: Not specified`.